C2PA-compatible tools, including the open-source c2patool command-line utility, let you inspect the Content Credential (a signed metadata manifest) on supported media that Claude produced with the code execution tool on the Claude API. Read an empty result with care. Four things remove the credential: re-encoding, format conversion, screenshots, and tools that strip metadata. A file lacking one might still have been produced with Claude.